Every Monday, an administrator at a furniture retailer opens claude.ai **Organization settings**, looks at a page of security results, and retypes them into a team newsletter. A colleague offers to script the chore and to note who changed what during the week.

The Compliance API can supply both parts. On November 5, 2026, it added Security posture data, in beta for Claude Enterprise organizations. One endpoint returned an organization's current Security posture results:

```
GET /v1/compliance/organizations/{organization_id}/security_posture
```

For history, the Compliance API's Activity Feed began recording changes to attestations on the **Security posture** page in claude.ai **Organization settings**. The script calls the endpoint with the retailer's organization ID for the present state and reads the Activity Feed for attestation changes. The beta was announced for Claude Enterprise organizations, so the retailer needs to be one.